Campaign Monitor is a marketing platform used to create, send and measure campaigns. It is listed as a plugin in the Claude marketplace, where its listing reads "Report, audit, and draft campaigns in plain language". After the plugin is connected to Claude, a user can check how campaigns performed, learn about their audience and draft the next campaign, all through plain-language requests.